**Q: I've run containment for years and always chased shipped parts before pulling stock off our own shelves. Does the Claude for Manufacturing NCR skill order things the same way?**

It does. The ncr-writeup skill, which writes nonconformance reports (NCRs), always orders containment customer side first: `installed_at_customer`, `at_customer`, `in_transit`, `wip_at_machine`, `finished_goods`. The reason it gives is that parts already in a customer's product are the escape, meaning suspect parts that have reached the customer, with a contractual clock running. Parts on the plant's own shelf, in the skill's words, "can wait an hour." Work in process at the machine and finished goods therefore come last in the recommended order.